A DevOps contractor's job that modifies Claude API keys logs nothing but "400" or "403" when it fails. Two failures with the same number could have different causes, and he cannot tell them apart from the log.

The Claude API's Update API Key endpoint, `POST /v1/organizations/api_keys/{api_key_id}`, gives its specific error codes in the response body, in the field `error.details.error_code`. Four codes are listed for it: `org_api_key_limit_exceeded` and `workspace_api_key_limit_exceeded` with status 400, and `api_key_requester_unconfirmed` and `sandbox_egress_restricted` with status 403. Since each status is shared by two codes, his job should parse the body and log that field next to the status number. Like any other method, this endpoint can also return the Claude API's general HTTP errors, so his handler needs a fallback branch for failures outside those four codes.